**Q: I replied to a busy session from `claude agents` and also sent it a slash command, but the command only ran once the turn was over. Is something lagging?**

That timing matches a change in Claude Code 2.1.287 (October 1, 2026). The release changed replies from `claude agents` to arrive as queued messages. It also changed slash commands sent while a turn is running so that they run when the turn ends. The one exception was `/stop`, which was left out of that deferral. Any other slash command that you send mid-turn waits for the current turn to finish.